**Q: When the ai-governance-legal cold-start interview reads our vendor AI contracts, what does it pull out?**

For each vendor, the `cold-start-interview` skill in Anthropic's ai-governance-legal plugin tells Claude to map four things from the agreement: data use terms, liability positions, auditability commitments, and any AI-specific provisions. Claude is also instructed to compare those terms with what the company said it requires and to flag the gaps. The interview frames the request as wanting to see what the company has "actually agreed to," and the agreements become the starting playbook for the plugin's `/vendor-ai-review` skill.